**Pinning as a permanent effect of `POST /v1/organizations/plugins/{plugin_id}`**

Pinning happens on every successful call to `POST /v1/organizations/plugins/{plugin_id}` in the Claude Enterprise Plugins API. The plugin becomes fixed to the version you named, and neither the API nor claude.ai offers a way to unpin it afterwards. This applies even when the named version is the one members already have: an unpinned plugin that receives its current `served_version_id` becomes pinned, and uploads that follow are no longer served automatically.